**Naming question: camelCase like `leftClick`, or something else, for tools in a TypeScript desktop driver?**

Use the tool names as they are. In a TypeScript subclass of `BetaAbstractComputerToolset20260801`, the beta class for Claude's computer use tool, the methods are called `left_click`, `cursor_position`, `screenshot`, `key` and so on. One exception applies: the `type` tool is spelled `type_`.

```typescript
protected override async type_(
  ctx: BetaToolsetCallContext,
  input: BetaComputerTypeInput
): Promise<void> {
  await this.display.type(input.text);
}
```

The form matters as well. Write each tool as a class method, for example `protected override async key(...)`, and not as an arrow-function field. The `display` member above stands for your own desktop wrapper, such as a VNC client.